# Worked Example: How Long Does a Deprecated MCP Feature Last?

A team's Model Context Protocol (MCP) client depends on a feature that has just been marked Deprecated. The team lead asks whether the client must change this week. The answer comes from separating the state of the feature from the state of the revision that contains it.

**The revision's label.** A revision may be Draft (in progress and not yet ready for consumption), Current (ready for use, and open to backwards compatible changes) or Final (a past, complete specification that will not be changed). The team builds on the Current revision, which is ready for use.

**The feature's state.** Deprecated is a mark on an individual feature, applied under the feature lifecycle and deprecation policy. It says that the feature remains part of the specification and is scheduled for removal. The feature the team uses is therefore still specified.

**The minimum period.** Two cases are possible:

- In the ordinary case, the feature stays in the specification for at least twelve months before it becomes eligible for removal.
- Under the policy's expedited-removal exception, the minimum is ninety days.

**What happens afterwards.** Passing the minimum makes the feature eligible for removal. It may then be Removed in a future revision. Both periods are lower bounds, and neither fixes a removal date.

**Result.** The client does not have to change this week. The team should find out whether the expedited-removal exception applies, because that decides whether it can count on at least twelve months or only on at least ninety days.